**Q: We switch between several Claude models, and not all of them take a system message partway through a conversation. How do we show elapsed time on each?**

Use two placements. The preferred form is a new message, specifically a mid-conversation system message, on every model that accepts one. For a model that doesn't, fall back to the in-message form: add the clock at the end of the newest user message, and leave each earlier clock exactly as it was sent. In neither form is earlier content rewritten, so the cached prompt prefix still matches.

Check each target model's migration guidance before adding the clock, because some models read harness text (text that your application inserts) inside or straight after a tool result as a possible prompt injection.